# How to find your way around the MCP Inspector TUI

The TUI is the MCP Inspector's terminal client for exploring a server's tools, resources and prompts. Before starting, check the terminal: the TUI requires a real TTY with raw-mode support. A headless CI job does not suit it, and the Inspector's CLI is the tool to use there.

1. Launch the TUI with a catalog, the file that lists your servers.

   ```bash
   mcp-inspector --tui --catalog mcp.json
   ```

2. Pick a server with the `Up` and `Down` arrows, then press `c` to connect.
3. Move focus with `Tab`, or backward with `Shift+Tab`. The order runs from the server list to the tab bar, then the list, then the details pane.
4. Change tabs by pressing the tab's letter, such as `t` for Tools, or by using `Left` and `Right` while the tab bar has focus.
5. Narrow a long list with `/`. `Enter` keeps the filter in place and `Esc` clears it.
6. Press `Enter` to act on the highlighted row: it selects an item, executes a tool or fetches a resource. `Up` and `Down` follow the focus, so they move through a list in one pane and scroll the details in another.
7. Expand the details pane to full screen with `+`. Inside a details dialog, `y` copies the value and `w` saves it to a file. A tool's result can be saved with `w` as well.
8. Press `d` to disconnect, and leave with `Esc` or `Ctrl+C`. If a dialog is open, `Esc` closes that dialog first.

For a forgotten key, press `?` at any moment when no dialog is open. It shows the full keybinding reference, including the keys that belong to the active tab, and a second press hides it.